On Monday morning Sofia, the on-call engineer at a travel site, sees a Claude Code runner quit as soon as it starts. The error contains `(HTTP 407)`, names the Agent Proxy, and suggests opting out.

For a Claude Code self-hosted runner behind the self-hosted Agent Proxy, she should work through these checks:

1. Update every copy of the proxy.
2. Check that the secret the runner starts with is current.
3. Check that the Agent Proxy key is for the same environment.

If the runner still fails, she contacts her Anthropic account team.

Opting out as the error suggests deserves thought first. A runner that registers directly with Anthropic needs direct access to the Anthropic API. While that access is open, sessions can reach the API without the proxy, and they hold tokens that also work without it.